**Does deleting a memory show up in its history?**

It does. In Claude Managed Agents (beta), removing a memory from a memory store is a mutation, and it produces a snapshot, called a memory version, just as creating or editing does. A developer who wants only the removals can call ListMemoryVersions and filter for `deleted`; filtering for `created` or `modified` picks out the other two kinds. The field holding these three values, and the filter that matches it, are both named `operation`.